Everything at a bike-share operator runs from scripts, including the setup of the Claude workspace behind its rider help chat. The team has registered its Amazon S3 bucket with Anthropic and wants the "is this ready?" step done in code too.

With customer-owned storage in Enterprise Frontier Safeguards (EFS, in beta), the Admin API calls Anthropic's record of the bucket an External Storage. Activating it is a request with no body. In Python:

```python
import anthropic

client = anthropic.Anthropic()

storage = client.beta.organization.external_storage.activate(
    "estrg_01SDCCSbTxrXDpWc1phhtcfK"
)

print(f"status: {storage.status.type}")
```

While the request runs, Anthropic checks the bucket, its KMS key, and the roles for Sealed Safety Data, which is the workspace data that the bucket stores. If everything passes, `storage.status.type` becomes `available`, and the bucket is ready to attach to a workspace.